**So once the plugin-dev example command has saved the settings file, what is Claude supposed to tell me? I'm guessing I need to restart and that the file stays out of git?**

Both guesses match. In its final step, the example command create-settings-command.md from Anthropic's plugin-dev toolkit has Claude pass along five things. It reports that the settings file was created at `.claude/my-plugin.local.md`, gives a summary of the current configuration, and explains how to edit the file manually if needed. It also reminds the user to restart Claude Code for changes to take effect, and notes that the settings file is gitignored, so it won't be committed to the repository.